Clearing a trademark globally from within Claude takes a series of separate jurisdiction-by-jurisdiction searches when the work is done through Haloo. The reason is the scope of a single search, which covers one mark in one jurisdiction. A second mark or a second jurisdiction means another search. This scope applies to Haloo Trademark Clearance, as stated on its Claude marketplace listing.